Captures with no reasoning in them, or recorded on the wrong model, give a meaningless pass when testing preserved thinking on the Claude API, the check that replayed thinking blocks still match their conversation. Three outputs expose such a capture: an advance count of the thinking blocks to be replayed, a warning when a conversation never replays more than zero of them, and a listing of the captured model ids. All three come from `drop_block_probe.py`, and the advance count appears when it runs with `--dry-run`.

```text
python3 shared/preserved-thinking-migration/drop_block_probe.py captures/ --dry-run
```